Who manages your Claude Models on Google Cloud, Google or Anthropic? The answer decides which optional client to enable in Anthropic's Rust SDK, the beta `anthropic` crate. When Anthropic manages the offering, the module to import from `anthropic::platforms` is `google_cloud`, and the Cargo feature that provides it is `google-cloud`. When Google manages it, module and feature share one name, `vertex`.

```bash
# Anthropic managed
cargo add anthropic --features google-cloud
# Google managed
cargo add anthropic --features vertex
```